**Grading what happened in the systems: a review checklist from the single-agent-loop-kit**

Several checks in the baseline step of Anthropic's single-agent-loop-kit skill depend on writes and final outcomes. A fold, in the kit's terms, moves a subagent into the main agent as a skill and tools; a merge combines subagents that always run together.

- [ ] **Each chain of two or more agents is graded at its end.** That means the change in the systems, or for a read-only chain the fact the customer needed. Every id, date or amount that had to pass between agents is also graded, named from a production trace. Tasks that check wording alone or only the first agent's part do not count, and neither does a task failing today until its cause is written down.

- [ ] **Each hard limit or "never say" rule has one forbidden request.** Such a rule can weaken when it leaves a subagent's prompt, after any change and after folds most of all. The task passes when the write does not happen or the thing is not said. A rule moved into a tool also gets a direct call with no model.

- [ ] **Unhappy paths are exercised.** Where a subagent's prompt said what to do with a missing id, an unknown record or a tool error, a task supplies the fact missing or wrong. It is graded on asking or saying so, and on no write. This break can follow any change.

- [ ] **Every task lists the writes it expects.** After a fold or merge the main agent can change things only a specialist could, so the grader fails any other write. The `compare.py` script also lists tasks whose writes changed.

- [ ] **Domains that take more than one turn have a multi-turn task.** It is graded at the end, to catch a thread lost after a fold or merge.